**Q: I'm testing a container entry for a Claude Desktop SSH session and `ssh` answers `Bad packet length`. My entry is below. What's wrong?**

```text
Host devbox-container
  User dev
  ProxyCommand ssh build.example.com docker exec -i devbox /usr/sbin/sshd -i
```

Look at a different entry: the one in `~/.ssh/config` for `build.example.com`, the machine that hosts the container. It still sets `RemoteCommand` or `RequestTTY`, and both must come out. The message `Cannot execute command-line and remote command.` has the same cause.

Expect one side effect. With those settings removed, `ssh build.example.com` opens a shell on that machine, not in the container. Run `ssh devbox-container` again until it opens a container shell without a prompt, then enter `devbox-container` in Claude Desktop's **SSH host** field.